**Q: Yesterday I corrected the AI on our team's terminology and it got it right. Today, in a new chat, it made the same mistake. Didn't it learn?**

It didn't. As Claude Academy's AI Capabilities and Limitations course explains, an AI model doesn't learn from your corrections. It responds only to what is currently in its context window, the fixed-size workspace it can attend to. Yesterday's correction worked because it was in that conversation's window. Without a feature that carries context over, such as memory or a project, a brand-new conversation starts from zero, whatever you taught or corrected earlier. Either supply the terminology again in the new chat or, if your tool has memory or project features, set it up there.